`ant` CLI 1.19.0, released on 2026-07-22, added API support for three Managed Agents features: model effort, initial session events and threads delta streaming. An earlier version of Anthropic's command-line tool, 1.14.0 from 2026-06-30, had added event delta streaming for Managed Agents, so the two kinds of delta streaming arrived in different releases.